**Process steps: a short story example**

Process steps are specific steps written into a prompt so that Claude thinks through a problem systematically. Claude Academy's Claude with Amazon Bedrock course gives this sequence for a short story about a character who discovers a hidden talent:

1. Brainstorm 3 talents that would create dramatic tension
2. Pick the most interesting talent
3. Outline a pivotal scene that reveals the talent
4. Brainstorm 3 supporting character types that could increase the impact of this discovery